The GitHub repository `microsoft/pyright`, the npm package `pyright` and the PyPI project `pyright` all refer to one tool. A developer searching either package registry uses the same name, `pyright`, whether working from npm or from PyPI. That tool is Pyright, a language server for Python, and it is what Anthropic's pyright-lsp plugin uses to provide static type checking and code intelligence in Claude Code.